How can you see the **Continue with Claude** dialog box repeatedly before your users do, and without starting Anthropic's review? Limiting it to a group of testers is impossible once Anthropic has switched it on, so the trial has to happen earlier. Sign-up from your connector (beta) provides a place for this, where the dialog box shows whenever you click **Connect** or **Test again**: your connector's test page on claude.ai.